**Listing everything that sessions behind the self-hosted Agent Proxy can reach**

Reviewing only your Claude Tag bundles, the named sets of access such as connectors and allowed domains, gives an incomplete picture of what sessions can call through the self-hosted Agent Proxy (public beta). Two other sources grant access with no bundle involved. An admin can add a connector or domain directly to Slack, a workspace, or a channel, and Claude Tag sessions there then have it. A connector can also extend to other cloud sessions when its page shows **Everywhere** under **Assign access**.